Haiku or Sonnet is the model decision facing anyone who builds ticket routing on the Claude API, and it turns on trade-offs among cost, accuracy and response time. Claude Haiku 5.5 suits the task. The larger Sonnet model becomes an option under any of three conditions: the classification requires deep subject matter expertise, it spans a large volume of intent categories (the labels a ticket can receive), or it calls for complex reasoning.